`{ type: "file", file_id: file.id }` is the shape of a file resource in Claude Managed Agents (beta). Placed in the `resources` array of `client.beta.sessions.create()`, it mounts a file that already exists in the Files API into the session. The `file_id` is the `id` returned by the upload call, and `mount_path` is an optional extra field. In the TypeScript SDK, without a `mount_path`:

```ts
const file = await client.beta.files.upload({
  file: fs.createReadStream("data.csv"),
});

const session = await client.beta.sessions.create({
  agent: agent.id,
  environment_id: envId,
  resources: [{ type: "file", file_id: file.id }],
});
```